# Troubleshooting: "MCP tool … (passed via --permission-prompt-tool) not found" in Claude Code

**Symptom.** A non-interactive Claude Code run, started with `claude -p`, ends without an answer and prints a message of this form, with your own tool's name in it:

```text
Error: MCP tool mcp__permissions__approve (passed via --permission-prompt-tool) not found. Available MCP tools: none
```

**Meaning.** When the run first needed a permission decision, the tool named in the `--permission-prompt-tool` flag was not among the connected MCP tools. There are two possible causes: the tool's server never connected, or no connected server exposes a tool with that name. The text after `Available MCP tools:` names the MCP tools that were connected, so compare it with the name you passed.

**Effect.** The missing tool does not stop Claude Code from sending your prompt. The run exits on the first tool call with this error and exit code 1, so the request was made but no answer comes back.

**Diagnosis.**

1. Rerun the same command with two more flags:

   ```bash
   claude -p "Fix the failing test" \
     --permission-prompt-tool mcp__permissions__approve \
     --output-format stream-json --verbose
   ```

2. Find the output line that contains `"subtype":"init"` and read its `mcp_servers` field. The server that provides the tool should be listed as `connected`.
3. Confirm that the name you passed matches the `mcp__<server>__<tool>` name that the server exposes. In the example, the server is `permissions` and the tool is `approve`.

If the server is simply slow and needs longer than 30 seconds to start, raise `MCP_TIMEOUT`, which sets the per-server connection timeout.